**I don't have an API key set up yet. I believe I can still check that the single agent loop kit runs, for free. True?**

True. Anthropic's single agent loop kit has a free check that needs no API key and spends nothing. From wherever you put the kit, unzipped first if you downloaded a zip, run:

```bash
cd single-agent-loop-kit/examples/support-desk
KIT_MODEL=fake python3 evals/run_eval.py --variant smoke
```

You should see nineteen lines ending in `19 tasks ran on the offline stand-in model, 0 harness errors. The plumbing works.` This only confirms the plumbing. The offline stand-in model follows keyword rules, so the run is not scored. Scores come from the real run described in the example's `RUNBOOK.md`.